Leaving off the MCP server's path, such as `/mcp`, is one way to get a Claude Enterprise MCP tunnel connector URL wrong. Using a subdomain that the tunnel doesn't recognize is another, and such a request never arrives at the proxy. Either edit the URL or add the missing name as a route, remembering that every install needs the match and that Docker Compose also needs the name under `servers` in `config/tunnel-client.yaml`.